Say a Go service has Claude fetch a web page and wants the fetch to go around the cache. That choice is made where the tool is declared. In the Anthropic Go SDK, web fetch is an Anthropic-defined tool represented by `WebFetchTool20260318Param`, and the bypass happens when its `UseCache` field is given `anthropic.Bool(false)`.

```go
uncachedFetch := anthropic.WebFetchTool20260318Param{
    UseCache: anthropic.Bool(false),
}
```